Comparing a first Claude API request with its exact repeat calls for the same figures on both sides. The cache side consists of `cache_creation_input_tokens`, which counts tokens written to the prompt cache, and `cache_read_input_tokens`, which counts tokens read from it. The regular side consists of `input_tokens` and `output_tokens`. All four are printed for the first request and again for the second by the cache probe, the scratch script used to test prompt caching when a project has no usage history. Producing those figures spends real tokens.